**Q: What kinds of things can the Automation Anywhere Code plugin build?**

A: The main artifact is the Automation Anywhere Process. The plugin's listing in the Claude marketplace describes these Processes as made up of forms, approvals, decisions and AI agent steps. A Process built by the plugin calls API Tasks and TaskBots, and the TaskBots are for Windows/macOS. Beyond those, the listing names four more things that Automation Anywhere Code covers: AI Skills, AI Agents, Document Automation and schedules. The plugin does this work directly in the user's Control Room through its API, starting from a plain-language request or a design document.